**The `version` field on `client.beta.sessions.create` as a rollback control**

The `agent` argument of `client.beta.sessions.create` in the Anthropic Python SDK accepts an object with `type`, `id` and `version`, which pins a Managed Agents session to one exact agent version. Setting `version` back to an older number is the whole rollback. Earlier versions stay on the server after an update, so no deploy is involved. A plain string such as `agent=AGENT_ID` does not pin anything and gets the latest version.

```python
session = client.beta.sessions.create(
    agent={"type": "agent", "id": AGENT_ID, "version": 1},
    environment_id=ENV_ID,
)
```